Every Monday, a restaurant manager faces a pile of tasks: supplier emails, the staff rota, a menu rewrite, and a decision about dropping a dish. He has started pasting all of it into an AI chat and accepting whatever comes back, even on matters he knows better than anyone. The skill he needs is Delegation, one of the four competencies (the 4Ds) of the AI Fluency Framework, taught in the Claude Academy course "AI Fluency: Framework and Foundations". Delegation means deciding what work to do with AI and what to do independently. It emphasizes that a person's own expertise and judgment remain the foundation of effective AI collaboration. In practice, he sorts the pile before opening the chat, choosing task by task which ones to work on with AI and which to keep for himself.